A key that works across all organizations under a parent may be one that only a parent organization owner switches back on. After the Claude Compliance API reports `API key has been deactivated.` for such a key, and the key was disabled but not deleted, the owner re-enables it on the API keys page at `admin.claude.com/api-keys`. This procedure applies when the parent organization is enrolled in Centralized Management.